Samir administers one regional office's Claude Enterprise organization and holds an Admin API key with the `read:plugins` scope. Curious about a Plugin in a sister office, he adds that office's ID to his request for the Plugin's shares and receives a 404.

That is the expected result for the `organization_id` query parameter on List Plugin Shares (`GET /v1/organizations/plugins/{plugin_id}/shares`). Reading a different organization is reserved for a `read:org_audit` or `read:compliance_org_data` key created for all of a parent organization's linked organizations. Any other key, including Samir's, may pass only its own organization's ID, and another organization returns 404.

The rule runs the other way for a key with no organization of its own. Such a key must always pass `organization_id`, even though the parameter is otherwise optional. To see the sister office's shares, Samir needs someone holding a suitably scoped parent-wide key.